A school district's identity administrator receives a ticket from the desktop team: teachers should sign in to Claude with their work accounts, and the team needs "two IDs" from her before it can continue.

The ticket concerns in-app Entra ID sign-in for Claude Desktop on 3P (third-party) with Microsoft Foundry, which requires an application registration. She opens the Microsoft Entra admin center at https://entra.microsoft.com and goes to **Identity → Applications → App registrations → New registration**. This takes permission to register an application in Microsoft Entra ID.

The two values to record are the **Directory (tenant) ID** and the **Application (client) ID**. The desktop team distributes `inferenceFoundryTenantId` and `inferenceFoundryClientId` in the managed configuration. The registration also needs an **Azure Cognitive Services** permission and **Authentication** settings for the chosen sign-in flow. Registration is needed only for in-app sign-in.